Seeing one tool listed twice is not a sign that it must be connected twice. The two entries, one among the user's own connectors and one on the plugin's Connectors tab, are a single tool, and whichever entry is authorized gets used. This can happen to anyone who had already connected the tool before installing Anthropic's Small Business plugin for Claude.